The `overrides` object in a custom Claude Code theme file maps color token names to color values, and the values accept five formats: `#rrggbb`, `#rgb`, `rgb(r,g,b)`, `ansi256(n)`, and `ansi:<name>`. In the last format, `<name>` is one of the 16 standard ANSI color names, such as `red` or `cyanBright`. Claude Code ignores unknown tokens and invalid color values.

```json
{
  "overrides": {
    "claude": "#bd93f9",
    "error": "ansi:red"
  }
}
```